# Worked example: a staged move to Claude Platform on AWS

A company runs a support bot and a document summarizer on a first-party Claude API organization. It wants both on Claude Platform on AWS, the Anthropic-operated API platform accessed and billed through AWS, and the move involves a private offer.

The platform lead first asks whether the current organization can be switched over. It can't, because sign-up through the AWS Console always produces a new Anthropic organization linked to the AWS account. The team therefore plans a cutover to a second organization.

**Setup.** An administrator works through the four phases in order. She signs up on the AWS Console service page, completes the Anthropic organization setup, creates a workspace and notes its ID, and signs in to the Claude Console.

**Offer timing.** Sign-up is completed before the private offer is accepted. The team then waits for acceptance before sending meaningful volume, since the discount starts at acceptance and never reaches back to earlier usage.

**Capacity.** The new organization sits on the Start tier, as all new Claude Platform on AWS organizations do. The team checks its rate limits, finds that the support bot needs more room, and files a request for higher limits in the Claude Console.

**Traffic.** The summarizer moves first, while the support bot stays on the first-party organization. The two organizations are independent and serve requests in parallel, so no single switchover moment is needed. During this period the charges stay separate, and the first-party organization continues under its current billing. The bot's traffic follows gradually until everything runs on the new organization.